**I run Claude Code on my desktop and on my laptop, and I end up pasting findings from one session into the other. I figured sessions just can't see each other. Still true?**

They can, through cross-session messaging. This Claude Code feature lets Claude list your other sessions and send them messages, whether they are on the same machine, on a different machine, or in the cloud. The sessions you run yourself can therefore exchange findings and status without your copying anything, and that covers sessions dispatched from agent view, the research-preview screen for background sessions. Think of it as a supporting tool for parallel work. It connects sessions that already exist and is not itself a way to run agents.